**Q: We're on a recent Claude Code, but no hint headers reach our gateway. Aren't they automatic?**

Only on a direct connection to the Anthropic API. Gateway hint headers, the per-request routing facts available in Claude Code v2.1.273 or later, are off by default for a custom base URL because a proxy that rejects unknown headers would fail the request. Turn them on with `CLAUDE_CODE_GATEWAY_HINT_HEADERS=1`, for example in the `env` block of managed settings:

```json
{
  "env": {
    "CLAUDE_CODE_GATEWAY_HINT_HEADERS": "1"
  }
}
```

Any other backend needs the same setting, including Amazon Bedrock, Google Cloud's Agent Platform, Microsoft Foundry, and Claude Platform on AWS. Setting the variable to `0` stops the headers on every connection.